**My multi-photo requests work fine on the Claude API. I'm porting them to Claude Models on Google Cloud (Google managed) and assumed I'd just swap the endpoint. Anything that could break?**

Two things could. Vision, Claude's image input, is available on the Google-managed platform through the Messages API for all models, so model choice is safe. But the only image source it accepts is base64, so any `image` block that uses a URL or a Files API `file_id` must be rewritten to embed the encoded data. The platform also has a lower request size limit than the Claude API has. Since base64 puts every photo inside the request body, a payload that fit before may now be too large, so test your biggest requests first.